A figure such as 59.6% for Claude Opus 5.5 at `medium` effort on Anthropic's research-task measurement should not be placed beside leaderboard entries, because the two sets of scores are not comparable. The grading followed the benchmark's rubric protocol but swapped in Claude Opus 4.6 for the original judge, and an Anthropic judge may lean toward the house style. The benchmark in question is DeepResearch Bench II.